How often, how long, and whether cached: a developer using the Claude API's beta advisor tool can answer each question in the tool definition. The number of times one request's executor model may consult the advisor model is limited by `max_uses`. The length of a single call's output, counting thinking and text together, is limited by `max_tokens`. Caching of the prompt that the advisor itself receives is switched on by `caching`. All three fields are optional.

```json
{
  "type": "advisor_20260301",
  "name": "advisor",
  "model": "claude-opus-5",
  "max_uses": 1,
  "max_tokens": 1500,
  "caching": {"type": "ephemeral", "ttl": "1h"}
}
```